Three advantages come with Anthropic-managed programmatic tool calling, the feature that lets Claude call your tools from code in a code execution container. First, it is safe and secure by default. Second, a tool definition enables it, so there is no infrastructure for you to run. Third, the environment and the instructions are optimized for Claude. It requires the code execution tool with version `code_execution_20260120` or later on a supported platform and model, and it is not available in Managed Agents.